**Brake pad write-ups and drivers' fuel charges**

An auto parts distributor uses Claude in two places. Mechanics browsing the online catalog read descriptions of each part, written from the distributor's product data. Delivery drivers submit card transactions, and each one comes back tagged with a label such as fuel, tolls, or meals from a list that the distributor's developer maintains. The developer asks whether generated text alone changes how these features are classed.

On Claude Platform, an offering is promptable or non-promptable depending on what end customers can do. Product descriptions and expense categorization are both typical non-promptable offerings, and both share the reason "fixed output." A person who browses the catalog gets descriptions written from the developer's product data. A person who submits a transaction gets a category from the developer's list. If the distributor's features work differently from these typical versions, they are classified by their own behavior.